**A slow route to a remote server**

A climate researcher on a Mac reaches her university's compute server through an intermediate machine. Her Code sessions in Claude Desktop often gave up before the slow route came up, and the sign-in dialog for the intermediate machine vanished while she was still looking up her password.

Claude Desktop v4.4212.0 (2026-10-29) addressed both symptoms. SSH connections through a proxy command or a jump host (the intermediate machine, set with ProxyJump) got a longer second try, so that a slow route has time to come up. That change covered Mac and Linux, and only where the SSH config sets no ConnectTimeout. The same release stopped the sign-in dialog for a jump host from closing after 30 seconds. The researcher updates the app and checks her SSH config, because the longer second try depends on ConnectTimeout being unset.